# Three access labels for Claude models on `bedrock-mantle`

Amazon Bedrock serves Claude through the Messages API on an endpoint named `bedrock-mantle`, and it sets access criteria for each model separately. The twelve models on that endpoint fall under three labels.

**Open.** Every Amazon Bedrock customer can use these six models:

- Claude Fable 5.1, `anthropic.claude-fable-5-1`
- Claude Fable 5, `anthropic.claude-fable-5`
- Claude Opus 4.8, `anthropic.claude-opus-4-8`
- Claude Opus 4.7, `anthropic.claude-opus-4-7`
- Claude Sonnet 5, `anthropic.claude-sonnet-5`
- Claude Haiku 4.5, `anthropic.claude-haiku-4-5`

**Criteria shown in the AWS console.** Four models are served on the endpoint, but their conditions have to be looked up on the Amazon Bedrock model access page:

- Claude Opus 5.5, `anthropic.claude-opus-5-5`
- Claude Opus 5, `anthropic.claude-opus-5`
- Claude Sonnet 5.5, `anthropic.claude-sonnet-5-5`
- Claude Haiku 5.5, `anthropic.claude-haiku-5-5`

**Active, verification required.** Claude Mythos 5.1 (`anthropic.claude-mythos-5-1`) and Claude Mythos 5 (`anthropic.claude-mythos-5`) are limited-availability models. They are live on `bedrock-mantle`, and using them depends on verification.

The label belongs to a version, not to a family. Within Opus, the two 4.x versions are open and the two 5.x versions need a console check. Sonnet and Haiku each have one open version and one to check. Both Fable versions on this endpoint are open, and both Mythos versions need verification.

Two versions carry none of these labels here because `bedrock-mantle` doesn't serve them. Claude Fable 5.2 and Claude Mythos 5.2 are offered only on `bedrock-runtime`, the Amazon Bedrock endpoint that hosts the `InvokeModel` and `Converse` APIs.